**Claude's four request-processing steps**

Claude handles an incoming request, such as one sent through Amazon Bedrock, in four steps:

1. It tokenizes the prompt, splitting the text into tokens.
2. It creates an embedding for each token.
3. It adds context based on the surrounding text.
4. It generates the output text.

Text generation is the last step in the sequence, so Claude does extensive work on the message before any reply appears. Prompt caching is the feature that reuses that earlier work across requests.